**Half-finished code on a laptop**

Ingrid is midway through a refactor. The changes exist only in the working copy on her laptop, and she wants an assistant beside her while she edits and tests. Her team uses Claude in Slack, so she considers asking there.

Claude Code is the match. It runs in her terminal or IDE and uses her own access: her local credentials and her filesystem. Only she sees the work, and it is best for hands-on coding in one's own checkout.

Claude Tag, the Slack product, does its work in an ephemeral cloud sandbox and not on her machine, and everyone in the channel sees it. Cowork runs in claude.ai chat with personal OAuth connectors and is meant for personal research and drafting. Since Ingrid's files are local and the task is hers, she uses Claude Code in that checkout.